In claude.ai, the **API** entry under **Organization settings** opens the API settings page, whose address is https://claude.ai/admin-settings/api-access. A Claude Enterprise organization uses this page to delete an Enterprise Admin API key, the scoped credential that programs send to the Admin API and the Compliance API. Sign in to claude.ai, open the page, and delete the retired key there. Do this only after the program has moved to a replacement key and its calls succeed.